# Troubleshooting a Metrics Narrative in Claude Cowork

A metrics narrative is a written explanation, with charts, of what moved in a product metric and why. These entries cover problems that can come up when producing one in Claude Cowork.

**The Product Management plugin is not available.** If your admin manages plugins, it may not be available to you yet. The plugin helps with feature specs, roadmaps, user research synthesis, stakeholder updates and the competitive landscape, but the narrative does not depend on it. Skip the plugin step and prompt Claude directly.

**The narrative's numbers need to match the dashboards.** Add the Databricks connector so that Claude queries the metrics tables directly and cites the same numbers the dashboards show. Each tool Claude should use, Amplitude for instance, gets its own connector, and permissions and access stay under your control.

**The analysis covers only the metric you mentioned.** Start the prompt with "find the anomaly". That wording lets Claude examine the whole funnel and locate the step that really changed, without fixing on whatever caught your eye first.

**The output is a pile of charts.** State a limit, for example "two charts that prove it". The result then stays at a before/after chart and a segment split.

**The draft does not read like your team's reports.** Place an example you like in the working folder, the folder on your machine that Claude reads from. Claude matches its structure and voice.

**You cannot tell what to verify first.** Add this line to the prompt:

```text
flag anything you're not confident about
```

The flagged items show where your review should begin.